The quote-build skill in Claude for Manufacturing, Anthropic's plugin for plant work, normally starts a quote by loading the intake form. When no intake form exists, it treats the request itself as a minimal intake. Part and quantity are taken as the user stated them, and every other field is set to null and listed on the missing register. The skill then builds from the best basis available and labels that basis. A recorded placeholder rate counts as a set rate.